Setting up tracking, GTM, consent, key events, sitemaps and indexing is one area of work for people who use Google Analytics 4 (GA4) and Google Search Console. A plugin in the Claude plugin marketplace lists all six as setup tasks that it covers. That plugin is Analytics & Search Console Skills, offered by Automations.app with 20 practical skills in total.